Slack's own IDs are the keys to use for a Claude Tag configuration kept in version control. A sync starts by finding each channel with them and setting up any that is missing, and only then compares settings. The Python SDK lookup in the Claude Tag API (beta, Claude Enterprise organizations only) filters by workspace and channel:

```python
client = anthropic.Anthropic()

page = client.beta.organization.claude_tag.slack_channels.list(
    slack_workspace_id="T01ABCD2EFG",
    slack_channel_id="C05HJKL6MNP",
)

for channel in page.data:
    print(channel.id)
```

The printed ID starts with `slch_` and is the one that update requests take.